Journal entries, variance analyses, and reconciliation are common workflows that Claude knows how to complete in Cowork once Anthropic's corporate finance plugin is in use. Teams that work differently can build their own equivalent. The underlying mechanism pairs skills, meaning specifications of how to complete a task, with connectors that reach data on other platforms. In Cowork, Anthropic's way of using Claude in the desktop app, such bundles are called plugins.